A student in an evening coding class has finished a Python file that defines a Model Context Protocol (MCP) server, and now wants a screen where he can poke at its tools. He doesn't know which command opens one.

The answer is the MCP Inspector, a browser-based testing tool built into the Python MCP SDK. Launching it takes two steps, and the order matters. First, he activates the project's Python environment; the project's README gives the exact command for that. Second, he passes his server's file name to `mcp dev`:

```bash
mcp dev mcp_server.py
```

If his file has a different name, that name replaces `mcp_server.py`. The command starts a development server and prints a local address to open in a browser. It launches version 2 of the Inspector, so Node.js 22.19 or later is also required.